Testing her travel-itinerary app against a Model Context Protocol (MCP) server, Claire sees the approval screen show a placeholder name. She is also unsure which identifier to send after the user clicks approve.

Her app uses Client ID Metadata Documents, in which an HTTPS URL pointing to JSON metadata is the `client_id`. In MCP authorization (version 2026-07-28), a successful validation of that document leads to these steps:

1. The authorization server shows the user a consent page with the document's `client_name`.
2. After approval, it sends an authorization code via the `redirect_uri`.
3. The client exchanges the code for an access token, using the same URL `client_id`.
4. The client sends MCP requests to the MCP server with that token.

Claire corrects `client_name` in her hosted document and reuses the URL in the token exchange:

```
client_id=https://app.example.com/oauth/client-metadata.json
```